# Troubleshooting: command blocked by the worktree isolation checks in Claude Code

**Symptom.** Claude runs a Bash, PowerShell or Monitor command in a Claude Code session that is isolated in a git worktree, and Claude Code refuses it. The text includes `is isolated in the worktree <path>, but`, and the words that follow give the reason. "Shared checkout" in these messages means the repository's main checkout.

**Match the wording to a cause and a fix:**

| Wording in the message | Cause | Your action |
| :- | :- | :- |
| `resolved to the shared checkout` | The command would run in the main checkout | None |
| `is in a different worktree` | The command would run in another worktree inside the main checkout | None |
| `runs git outside it` | A Bash or Monitor command points git at the main checkout, or at another worktree inside it | None |
| `verify`, `verified`, `computed at runtime`, or `hands text naming git to a shell` | A version before v2.1.345 couldn't tell from the command's text where git would run | Update to v2.1.345 or later |

The first three rows need nothing from you because the refusal tells Claude how to proceed. In the git case, it states that a worktree-isolated session's git commands must stay in its own worktree and directs Claude to run the equivalent command there, without the outside path.

The last row reflects older behavior. Releases before v2.1.345 refused a command when its text left the git location unclear, in addition to refusing commands aimed outside the worktree.

**If the main checkout really is the target.** Open a terminal outside the session and run the command yourself.